The Free plan is one of the six pricing plans Anthropic offers for Claude, alongside Pro, Max, Ultra, Team, and Enterprise. According to the claude.com homepage, it gives limited use of Claude and requires no payment. Like all Claude plans, it is subject to change at Anthropic's discretion.